**Q: Odd one: `stdout` is missing from some of my code execution results on the Claude Messages API. It seems to happen when web search is involved. Bug?**

That is expected behavior. When Python code that Claude ran with the code execution tool called the web search tool, the beta Messages API (`POST /v1/messages`) returns an `encrypted_code_execution_result` block in place of `code_execution_result`. Standard output comes in encrypted form, in `encrypted_stdout`, and there is no `stdout` field. The other fields remain: `stderr`, `return_code`, and a `content` array of `code_execution_output` blocks, each with a `file_id`.

```json
{
  "type": "encrypted_code_execution_result",
  "encrypted_stdout": "...",
  "stderr": "",
  "return_code": 0,
  "content": []
}
```

Check `type` before you read `stdout`.